Who may run the setup, and where? Each step belongs in the organization through which the customers' traffic flows, and the person doing it must hold the Organization Admin role. That admin also needs Anthropic's prior approval of the company. These are the entry conditions for offering Enterprise Frontier Safeguards (EFS) to customers on Claude Platform. A company with a promptable offering shouldn't treat approval as covering that case, because some approved companies can't offer EFS for one.